Chloe Aydin, a product manager, worked through her confusion about base rates with Claude and received a concept map, a one-page visual linking that idea to related ones. Three unfamiliar topics now sit on it, and she expects to have to explain her background from scratch for each.

She can continue in the same conversation. Claude Opus 5.5 carries instructions through longer exchanges without drifting, so the diagnostic context, what it learned about her understanding, holds as she moves through related topics. Her request might read: "Now that I understand base rates, create a learning sequence covering signal detection theory, information gain and the prosecutor's fallacy one at a time, with a workbook exercise for each." She then works through the map piece by piece.